**Q: What's Chunk? I saw the name next to CircleCI.**

Chunk is an autonomous agent that CircleCI built on Claude. It resolves maintenance issues in CI/CD (continuous integration and continuous deployment) and validates its own fixes before a human ever sees them.

Anthropic Deputy CISO Jason Clinton mentions it in his July 21, 2026 article "How Anthropic secures its AI-native software development lifecycle." According to Clinton, CircleCI's approach doubled the rate at which agent tasks convert into completed pull requests. He presents CircleCI as an organization that reached a conclusion similar to Anthropic's about automated checks in the testing stage.